A Java request with no thinking configuration got no thinking from Opus 4.7 or Opus 4.8. Point the identical request at Claude Opus 5 and the model may now reason before answering, because thinking is on by default for it. What runs is adaptive thinking, where Claude chooses the timing and amount of reasoning. In the Claude API Java SDK, omitting `.thinking(...)` on Claude Opus 5 is the same as passing `ThinkingConfigAdaptive`.